**Worked example: checking on RFP work with the AutoRFP.ai connector**

Consider a proposal manager whose team keeps its RFP (request for proposal) work in AutoRFP.ai, which its Claude marketplace listing calls AI RFP software with source-grounded answers. She meets the connector's stated requirement, since she has an AutoRFP.ai account. Once the connector is added, her live RFP, DDQ (due diligence questionnaire) and security questionnaire projects are available in Claude, and so is her AI library.

She makes three requests, each of a kind that the listing describes:

1. She asks Claude what is outstanding across her current RFP projects.
2. She asks for a list of the questions that are still waiting on answers.
3. She picks one of those questions and asks Claude to search the content library for its topic. The listing says that the search covers every record in the library.

All three requests are made without leaving the conversation.

The connector provides seven tools. One name begins with `get`, five begin with `list`, and one begins with `search`:

- `get_project`
- `list_content`
- `list_content_usage`
- `list_projects`
- `list_requirements`
- `list_tags`
- `search_content`

Two of these names refer to projects (`get_project` and `list_projects`), and three refer to content (`list_content`, `list_content_usage` and `search_content`). The remaining two are `list_requirements` and `list_tags`.